**I want to sign off on every change myself. Which mode in Claude Desktop does that?**

Choose **Manual**. In the Code tab of Claude Desktop, this permission mode makes Claude ask first whenever it wants to edit a file or run a command. You're shown a diff and can accept or reject each change individually.

Select it from the mode selector under the prompt box or from **Permission mode** in the **+** menu, depending on which you see. Its settings key is `default`, so that's the value to give `permissions.defaultMode` if you want Manual as the default for new local sessions. Cloud sessions support Accept edits, Plan, and Auto, so Manual isn't among the options there.